**Keeping inputs and outputs out of Anthropic's model training**

What a person sends to Claude and what Claude returns stay out of model training by default when the product in use is one of Anthropic's commercial offerings. Claude Gov, the Anthropic API and Claude for Work are examples of that group. A developer calling the Anthropic API therefore has nothing to switch off to get this treatment. It stops being assured only if the user explicitly submits feedback or a bug report to Anthropic, or gives permission in some other way for the data to be used.